`docker compose restart postgres` brings the PostgreSQL database back after you have freed space on a full Docker disk in self-hosted Claude Managed Agents. Run it from the Compose directory and follow it with the command that starts the stack:

```bash
docker compose restart postgres
docker compose up -d
```

An agent's command that filled the disk can run again. Interrupt that agent's session immediately, and afterward free additional disk space.